**Stored specimens and data in the NIH/FDA clinical protocol template**

Anthropic's anthropics/healthcare GitHub repository contains a Claude Code skill called clinical-trial-protocol, and among its assets is FDA-Clinical-Protocol-Template.md. The file is a suggested format for Phase 2 and 3 trials funded by the National Institutes of Health (NIH) and conducted under a Food and Drug Administration (FDA) Investigational New Drug (IND) or Investigational Device Exemption (IDE) application. Three consecutive parts of the template are Section 10.1.4, "Future Use of Stored Specimens and Data"; Section 10.1.5, "Key Roles and Study Governance"; and Section 10.1.6, "Safety Oversight".

Section 10.1.4 deals with material that outlasts the trial. If intended specimens or residual specimens are retained after the study is complete, the protocol should include the provisions for consent. It should also set out the options a participant has for agreeing to future use of their specimens, images, audio or video recordings.

Storage details come next. The writer specifies the location or locations where specimens or other data will be maintained, if other than the clinical site, and how long they will be stored. The protocol says whether the site's Institutional Review Board (IRB) will review future studies, and it describes how confidentiality will be protected in those studies. The template's examples of such protections are coding, bar-coding or de-identifying specimens and redacting identifying information from audio recording transcripts.

Genetic testing needs an explicit answer in either direction: the protocol includes a statement that it will or will not be performed. For further information on future use of study records, Section 10.1.4 refers readers to Section 10.1.3, Confidentiality and Privacy, and Section 10.1.9, Data Handling and Record Keeping.